**Q: I'm on Claude Max and I've been claiming the monthly API credits. If my plan gets refunded, do those credits vanish, or do I get cash for them?**

Neither happens. Once your plan is refunded, no new monthly API credits arrive. The credits already in your possession remain usable until their expiry date, so you can keep spending them until then. They can't be refunded, which means an unused balance isn't converted into money. The same rule covers all three plans it applies to: Claude Max, Claude Ultra and Claude Team, whenever monthly API credits were claimed on the plan before it was refunded.